`/focus` is the Claude Code command that gives a pared-down view holding three things: your prompt, a one-line summary of the work, and the response. Claude Code 2.1.269, released on September 11, 2026, added a spinner tip that suggested this command. The tip was the new item in that release, and it pointed users to:

```text
/focus
```